**Protecting seeded notes during a live demo**

Seeded memory notes get orphaned if provisioning is repeated, since a second run produces duplicate resources along with a brand-new memory store. Nothing breaks outright, but the prepared notes are left behind. A presenter avoids this by demonstrating what already exists: the version list of the head of research agent in the Console, and in Act 6 the deployment made during prep, started with **Run now** instead of being created anew. This is why the presenter notes of Anthropic's Research Desk workshop (anthropics/cwc-workshops) say to leave **Create your agent** and **Staff the desk** alone on stage.